The clinical-trial-protocol skill in Anthropic's anthropics/healthcare GitHub repository begins every invocation by telling Claude to display a welcome menu, then to stop and wait for the user's selection. Option 1 is Research Only, which covers Steps 0-1. Option 2 is Full Protocol, which covers Steps 0-5. Option 3 is Exit. The first two choices set a mode variable before the matching workflow logic starts, to one of these values:

```
execution_mode = "research_only"
execution_mode = "full_protocol"
```

Choosing Exit ends the skill with the message "No problem! Restart the skill anytime to continue."